Elicitation and sampling are two Model Context Protocol (MCP) features that, according to the `build-mcp-server` skill in the mcp-server-dev plugin, share the same trigger: the server, in the middle of a tool call. Elicitation asks the user for input without the developer building UI. Sampling is for cases where the tool's logic needs LLM inference. The skill separately cautions that host support for elicitation is new, so a server should check `clientCapabilities.elicitation` first and have a fallback.